Claim decomposition is the first step of the `/fact-check` command in the research agent of Anthropic's claude-agent-sdk-demos repository. The command gives Claude three instructions here: break the claim into verifiable components, identify the key facts that need checking, and note any ambiguities in the claim. The later search and assessment steps work on the components that this step produces.